**Q: The MCP Inspector page loaded fine, but my server says "Disconnected." Did I break something?**

That status is what you see before connecting. In version 2 of the MCP Inspector, the browser-based testing tool in the Python MCP SDK, your server appears as a card with a switch on it. Turning that switch on is the first step: it starts your server and connects the inspector to it. The status then changes from "Disconnected" to "Connected".

Launching the inspector with `mcp dev mcp_server.py` gets you the interface, and the switch gets you the running server. Version 1 of the inspector looks different, so older screenshots may not match what you see.